Say only the workload running as `my-service-account` in `my-namespace` should reach the Claude API with its Idira Secure Workload Access (SWA) identity. Matching on its complete SPIFFE ID, together with the audience `https://api.anthropic.com`, achieves that:

```json
{
  "name": "swa-prod-my-service-account",
  "issuer_id": "fdis_...",
  "match": {
    "subject_prefix": "spiffe://prod.example.com/k8s-nodegroup/ns/my-namespace/sa/my-service-account",
    "audience": "https://api.anthropic.com"
  },
  "target": { "type": "service_account", "service_account_id": "svac_..." },
  "workspace_id": "wrkspc_...",
  "oauth_scope": "workspace:developer",
  "token_lifetime_seconds": 600
}
```

Although the field is called `subject_prefix`, it holds the entire ID here. The object as a whole is a Workload Identity Federation federation rule.